**Q: Since every piece starts from the same template, I assume the algorithmic-art skill wants the same sliders and roughly the same algorithm each time, for consistency?**

That isn't what the skill asks for. The algorithmic-art skill, part of the anthropics/skills GitHub repository, tells Claude: "Every artwork should have unique parameters and algorithm!" Consistency is the job of the fixed parts of `templates/viewer.html`, such as the layout, the Anthropic branding, the seed controls and the action buttons, which exist to give a consistent user experience. Everything outside those fixed parts, including the algorithm and the parameters, is there to express the unique vision of the particular piece.